**Q: I want to try mounting `anthropics/claude-cookbooks` in Claude Managed Agents. What kind of GitHub credential should I make, and where does it go?**

A fine-grained personal access token with public-repo read access is enough, because that repository is public. It goes in the `authorization_token` field of the session's `github_repository` resource. With the Python SDK, you can read it from the environment:

```python
import os

GH_TOKEN = os.environ.get("GITHUB_TOKEN")

repo = {
    "type": "github_repository",
    "url": "https://github.com/anthropics/claude-cookbooks",
    "authorization_token": GH_TOKEN,
    "checkout": {"type": "branch", "name": "main"},
}
```

Pass `repo` in the `resources` list of `client.beta.sessions.create`, with `betas=["managed-agents-2026-04-01"]`. The session needs an Anthropic-hosted `anthropic_cloud` environment, since self-hosted sandboxes don't clone GitHub repositories.